One worker agent may finish in two minutes while another takes twenty, leaving the coordinator to deal with a partly completed job. Autonomous workers also have no easy way to pass intermediate findings to each other, so when one's work affects another's, neither knows and the outputs may clash. An orchestrator, by contrast, can mediate between its subagents and route information. Anthropic cites these difficulties as weaknesses of the agent teams pattern, for which independent subtasks are the critical requirement.